To tell a Linux transcription bot which Zoom meeting to join and how to authenticate, the transcription bot use case in the partner-built Zoom plugin (anthropics/knowledge-work-plugins on GitHub) relies on environment variables. Zoom SDK credentials go in `ZOOM_CLIENT_ID` and `ZOOM_CLIENT_SECRET`, and the meeting is identified by `ZOOM_MEETING_NUMBER` and `ZOOM_MEETING_PASSWORD`. The transcription service key is `ASSEMBLYAI_API_KEY`, while the bot itself is controlled by `BOT_NAME`, `BOT_JOIN_RETRY_ATTEMPTS` and `BOT_JOIN_RETRY_INTERVAL_MS`. All eight variables live in a `.env` file.